`/macro-research` is a slash command in the FXMacroData plugin for Claude. It takes a macro research question and routes it through the FXMacroData tools that are available, with provenance, meaning a record of where the information came from. The command is one of six shown on the plugin's Claude marketplace listing, next to commands such as `/macro-brief` and `/pair-brief`.